An empty password is acceptable in a Claude Tag Bundle credential for HTTP Basic authentication, but the field itself can't be dropped: `password` is required, so a developer with nothing to put there sends `""`. Its partner `username` is also required, and it is where the API key goes for services that take their key as the username. Both values are secret. The credential type with these two fields is `basic`, one of four that the Claude Tag API (beta, only for Claude Enterprise organizations) can add, update and delete.